Priya leads a payments team and wrote a small script to stop Claude Code from running certain shell commands. After someone renamed a folder, the script's path broke, and for a while every command ran as if the guard didn't exist.

Her script is a hook, a handler that Claude Code runs automatically at a point in its lifecycle. On most events, when a hook fails or times out, Claude Code carries out the action anyway, so a wrong path or a crashing script lets everything through. To make a broken guard stop the action, she adds one field to the hook's definition:

```json
"onFailure": "block"
```

The field works on `command`, `http`, and `mcp_tool` hooks. It requires Claude Code v2.1.295 or later, and v2.1.328 or later on `mcp_tool` hooks.